Detecting and preventing unauthorized changes to an AI agent's configuration can start with version control, mandatory review of each change and a full change history. A stronger step adds cryptographic signatures on approved configurations, checks them ahead of deployment, and refuses any configuration whose signature is missing or invalid. Anthropic's guide "Zero Trust for AI agents" assigns the first set of practices to its Foundation tier for configuration integrity and the second to its Enterprise tier.